A team deciding where its Claude Managed Agents definitions should live is advised to keep agents and environments as files under version control. The work then splits in two: the application starts sessions using a stored ID (the data plane), while creating and updating the definitions (the control plane) goes to the CLI. The command that syncs those files is `ant apply`. SDK calls that create agents in code, such as Python's `client.beta.agents.create`, remain available when a program has to do the provisioning itself.